**What actually shows up in my browser when I run `ant beta:sessions connect --web`?**

You get a single-file browser viewer called `viewer.html.gz`. The `ant` tool is the official CLI for the Claude Platform, and when you run this command it serves that one file:

```sh
ant beta:sessions connect --web
```

In the anthropics/anthropic-cli GitHub repository, the file lives at `internal/sessions/web/viewer/viewer.html.gz`. It is a prebuilt build of the Console session viewer, packaged as one gzipped HTML file and embedded into the `ant` binary as-is, so the page you open comes from the CLI process itself.